**Q: New operator here. The model entries on our self-hosted Claude Managed Agents server can have `forced_tool_choice_supported` and `inference_geo_supported`. What do they each declare?**

They're independent fields of a `models.settings` entry, and each tells the server what the model accepts. `forced_tool_choice_supported` says whether the model takes a request that forces it to call one tool. The server sends that kind of request in one situation only, to run a `web_search` or `web_fetch` call. With `false`, the server never forces a tool on that model. `inference_geo_supported` says whether the model accepts `inference_geo`. An added model could look like this:

```yaml
models:
  settings:
    acme-sonnet:
      fast_supported: false
      forced_tool_choice_supported: false
      inference_geo_supported: false
```